A limit on change complexity appeared early when Spotify automated its migrations with deterministic scripts. Niklas Gustavsson, who is Chief Architect and VP of Engineering at Spotify, traced that ceiling to the enormous API surface of code, which makes scripted edits complicated very quickly. The scripts worked through traditional static analysis, for instance transforming a program's abstract syntax tree, and millions of the pull requests they generated were merged. They made both code and configuration changes, and they were the basis of the first version of the system Spotify calls fleet management.